**Where MCP community members collaborate on a specific solution**

When Model Context Protocol (MCP) community members want to work together on one particular proposal (MCP proposals are called SEPs), on several SEPs that share a theme, or on a Project with official endorsement, the kind of group defined for that purpose is the Working Group. It differs from an Interest Group, which collects problems through discussion. The proposal that set this goal is SEP-1302, dated 2025-08-05, which is Final, on the Standards Track, and kept as a historical record that omits later changes.